# A Member's Checklist for Cowork, Claude Code and Projects on Claude Enterprise

Your usage on Claude Enterprise is counted in tokens, small chunks of the text that Claude reads and writes, and it comes out of a consumption pool. These checks cover the habits that are in your hands.

**Know which surfaces consume more.** Cowork and Claude Code are agentic: Claude takes many steps on its own in them. They do more behind the scenes than one chat exchange does, so expect each task to tend toward higher consumption.

**Before starting an agentic task:**
- Define its scope.
- Point it at the files that matter for the job.

**After starting one:**
- Remember that a task left running keeps drawing from the pool even when you are no longer managing it.
- Look over your Cowork scheduled tasks regularly. They continue to consume on their cadence whether or not anyone watches them.
- Delete scheduled tasks you no longer need, just as you would stop compiling a recurring report that nobody reads.

Your admins have no dedicated control for this today, which is why the cleanup falls to you.

**When you work in a Project:**
- Its instructions and files persist for everyone the project is shared with, so they can be reused without being supplied again.
- That context is present in each conversation in the project. A skill offers similar reuse but loads on demand, only when a task calls for it.